# Worked example: migrating a plugin tool to Anthropic C# SDK 13.21.0

A team has a C# tool that calls the beta plugins methods. It writes installation settings, reads marketplace details and flags plugins by scan result. Version 13.21.0 (2026-12-14) added plugins and plugin marketplaces outside beta, and the team works through the changes in four passes.

**Pass 1: the header.** The beta plugins methods and commands stopped sending `ce-plugins-2026-09-01`, since the API has no further need for it. The team deletes a test that expected the header.

**Pass 2: installation settings.** The beta method that writes a plugin's installation setting was renamed from set to update, matching its name outside beta, and the CLI command was renamed likewise. The team changes both and removes a branch for the `organization_member` target variant, which the release took away.

**Pass 3: type names.** Six sets of error and details types left the beta namespace and lost their Beta prefix: those for `plugin_name_taken`, `registration_pending`, `scan_failed`, `scan_pending`, `skill_name_taken` and `unsupported_charset`. Plugin types that had been nested under each use became shared named types. Names for the gitlab marketplace source and the cli component type adopted each language's spelling of GitLab and CLI. The same happened to SHA in `commit_sha` and `last_sync_read_sha` on marketplaces, and in `sha` on the beta Managed Agents commit checkout.

**Pass 4: the change that raises no error.** The field `content_scan.reason` became an enum with snake_case values, so `credential-exposure` is spelled `credential_exposure`. A comparison against an old kebab-case string simply stops matching. The team searches for every such string and replaces it.